The `/claim-chart` skill in Anthropic's claude-for-legal repository, which builds patent claim charts and civil element charts, always calls for CSV output. Each chart gets two files:

```
[chart-slug].csv
[chart-slug]_sources.csv
```

The first file holds the chart's values. The second, a companion file, holds the verbatim quotes, pin cites and notes.